Each object in the `configs` array addresses exactly one tool of the Claude Managed Agents built-in toolset. The array sits in the `agent_toolset_20260401` entry of an agent's `tools` (beta header `managed-agents-2026-04-01`). An object picks its tool with `name` and then overrides what `default_config`, the toolset's default settings, would otherwise give that tool. This object switches off `bash`:

```json
{ "name": "bash", "enabled": false }
```